The program director of a city library system has a one-line goal: learn why families stop attending weekend events. She has no questions drafted, no participants lined up, and no date set.

Her organization subscribes to Remesh, the research platform for structured conversations with hundreds of participants at once, and she has added the Remesh connector for Claude. The connector's design-and-launch side covers each missing piece. It lets her turn the research objective into a discussion guide, the plan of questions for the conversation. She can then build and refine those questions, recruit a targeted audience, and schedule the conversation.

She starts by stating the objective and asking for a discussion guide, reworks questions that miss the point, describes the families she hopes to reach, and picks a time. All four steps happen through the linked Remesh workspace.